**How is the `matters/` folder organized in the Litigation Counsel Plugin?**

It has two layers. The Litigation Counsel Plugin (`litigation-legal` in the anthropics/claude-for-legal GitHub repository) keeps its portfolio of matters in `matters/`. The first layer is `_log.yaml`, the ledger that covers the whole portfolio. The second is one folder per matter, named with the matter's slug (its short identifier), which holds the detail for that matter alone:

```
matters/
├── _log.yaml                  # ledger (all matters, including closed)
├── _README.md                 # this file
└── [matter-slug]/
    ├── matter.md              # narrative intake + theory + posture
    └── history.md             # append-only event log
```

The `_README.md` beside the ledger documents the folder's conventions.